A travel-guide publisher is porting its Go pipeline for bulk city write-ups so that it can use a beta capability of Claude. Before touching the code, the lead engineer wants a checklist of type names to rename in the submit, poll and read stages.

Beta work on the Message Batches API runs on `client.Beta.Messages.Batches` in the Claude Go SDK, where every batch type has a `Beta` twin. By stage, they include:

- Submitting: `BetaMessageBatchNewParams` for the whole batch (it carries `Betas`), `BetaMessageBatchNewParamsRequest` for one request, and `BetaMessageBatchNewParamsRequestParams` for that request's parameters, whose `Messages` are `BetaMessageParam`.
- Polling: `BetaMessageBatchGetParams`.
- Reading results: `BetaMessageBatchResultsParams` for the call, and `BetaMessageBatchSucceededResult` for a request that succeeded.

The five batch names ending in `Params` or `Request` and the result type are each the familiar non-beta name with `Beta` placed in front.